**Why Google Workspace can lock people out of their Claude seats**

An organization that connects Claude to Google Workspace relies on two mechanisms. SCIM auto-provisioning creates each person's account and seat in the Claude organization. SAML single sign-on (SSO) authenticates the person at login. Claude links the two by email: the address is the primary identifier that matches an SSO login to a provisioned seat, and the match must be an exact string match.

Google Workspace makes a mismatch possible because an account has one primary email and may have several aliases. An alias reaches the same person but is a different string, so Claude cannot pair it with the primary address, and access is blocked. The most frequent case is SCIM sending an alias while SAML sends the primary email, or the reverse.

Four kinds of address field can feed the mappings:

| Google attribute | Role |
|---|---|
| `primaryEmail` | Most reliable; recommended for both SCIM and SAML |
| Email aliases | Sometimes mapped in SCIM by mistake |
| Custom schema fields | Used in advanced mappings; can be blank for some people |
| Organization unit email | Rarely used, in complex organization structures |

The layout of the Google Admin console adds to the risk. Auto-provisioning settings and SAML attribute mapping for the Claude app are configured independently, on separate tabs of the same app. An admin may correct one tab and overlook the other, so both need to be verified.

This mismatch concerns Claude Enterprise plans and Console organizations that use SCIM provisioning. Team plans have no SCIM provisioning, so the scenario does not apply to them.